**Is there a history of Skill uploads and removals somewhere? Our scripts use a Developer API key, and I doubt those calls show up next to Console clicks.**

They do show up, provided your organization's Compliance API is on. Its Activity Feed records the creation and deletion of Agent Skills and of Skill versions, and it covers three routes: the Claude Console, a CLI sign-in, and a Developer API key. Your scripts and your Console users therefore land in the same trail.

The condition matters more than the route. Operations performed while the Compliance API is off are not recorded, and enabling it afterward cannot recover them. Set up the Compliance API first, and count on the Activity Feed only for changes made from that point on.